An Enterprise organization still on Claude's legacy memory experience currently has no way to import memories from another AI provider. Outside that case, the feature known as memory import is open to people on the Free, Pro, Max, Ultra, Team, and Enterprise plans. The supported places to run an import are Claude on the web and the Claude Desktop app.